The repository for Anthropic's commerce agent blueprint contains complete, working implementations of a shopping agent and a merchant agent. These can be built using the Messages API, the Agent SDK or Claude Managed Agents (beta). A team can see the agents running in a self-guided demo before writing any code, and then work with Claude Code to customize them to its catalogs, policies, brand and more.